`messages.create` in the Anthropic Python SDK takes `inference_geo` as a keyword argument, at the same level as `model`, `max_tokens` and `messages`. The argument sets where model inference runs for that one request and needs a Claude 4.6 or later model. This call asks Claude Opus 5.6 for US-only inference:

```python
client = anthropic.Anthropic()

response = client.messages.create(
    model="claude-opus-5-6",
    max_tokens=1024,
    inference_geo="us",
    messages=[
        {"role": "user", "content": "Summarize the key points of this document."}
    ],
)
```